**I'm new to this, and the name makes me assume the Oracle AI Data Platform Workbench Spark Connectors plugin only works with Oracle products. Would it be useless for our Snowflake and S3 data?**

No, it covers both. This Claude Code plugin, which supplies Spark connector skills for Oracle AI Data Platform Workbench, lists a group of external systems alongside its Oracle and OCI sources. Those external systems are PostgreSQL, MySQL/HeatWave, SQL Server, Snowflake, Azure ADLS Gen2, AWS S3, generic REST, custom JDBC and Excel. Snowflake and AWS S3 each appear by name, while the REST and JDBC entries are labeled generic and custom rather than tied to one product.